**Q: I assume that if I ask `/privacy-legal:customize` to remove a regulatory regime from my profile, it just deletes that part. Is that how it goes?**

It isn't. One of the guardrails in the `customize` skill of the privacy-legal plugin (anthropics/claude-for-legal) is "Never delete a section." When a user wants to "remove" a regime from scope, the skill tells Claude to offer to mark the regime with this label instead:

```
[Not currently in scope]
```

Claude is also to explain what flagging drops as a result of the change. The section itself stays in the privacy practice profile.